**Letting a non-browser client reach the MCP Registry verification file**

A request that comes from cloud infrastructure instead of a browser on a residential network is easy for edge security to challenge or reject. The official Model Context Protocol (MCP) Registry, currently in preview, verifies domains with exactly that kind of request, so a WAF, a bot-management rule or an "under attack" rule commonly blocks it. Publishers fix this by exempting `/.well-known/mcp-registry-auth` so that plain HTTPS clients pass, and by removing redirects on the path. After those changes, they retry `mcp-publisher login http`.